**A colleague told me the version header is mandatory when pulling artifact analytics from the Claude API. Is that right, and what value do I send?**

It is not mandatory there. On the Get Artifact Activity endpoint, `GET /v1/organizations/analytics/artifacts`, the `anthropic-version` header is an optional string. A typical curl request does include it, with the value `2026-10-21`:

```bash
curl -G https://api.anthropic.com/v1/organizations/analytics/artifacts \
    -H 'anthropic-version: 2026-10-21' \
    -H "Authorization: Bearer $ANTHROPIC_API_KEY" \
    -d 'date=2026-09-01'
```

What the call does require is the `date` query parameter, a UTC day in YYYY-MM-DD format, and an API key with the `read:analytics` scope. Don't confuse the two dates in the command: `2026-10-21` is the version value, and `2026-09-01` is the day being reported.